**Upload, then ask: the two calls**

Getting an answer from Claude about a stored PDF takes two Python SDK calls. The first sends the file, opened for binary reading, and returns an object with an ID. The second is a Messages API request whose `document` block names that ID. These calls are `client.files.upload`, from the Files API, and `client.messages.create`.

```python
import anthropic

client = anthropic.Anthropic()

with open("/path/to/document.pdf", "rb") as f:
    file_upload = client.files.upload(file=("document.pdf", f, "application/pdf"))

message = client.messages.create(
    model="claude-opus-5-6",
    max_tokens=1024,
    messages=[
        {
            "role": "user",
            "content": [
                {
                    "type": "document",
                    "source": {"type": "file", "file_id": file_upload.id},
                },
                {"type": "text", "text": "Summarize the conclusions."},
            ],
        }
    ],
)
```

Base64-only platforms (Amazon Bedrock, Google-managed Google Cloud) exclude this route, and on Microsoft Foundry the deployment must be Hosted on Anthropic.